**Q: Quick check on Claude for Financial Services: if I install an agent plugin like the Earnings Reviewer, do its skills come with it? I believe they do.**

They do. Every agent plugin in Claude for Financial Services (`anthropics/financial-services`) is self-contained: it bundles the skills it uses, so installing the agent is all you need. Each agent is named for the workflow it runs, which is how you tell which ones match your work. The repository's README calls the agents "starting points." It advises installing the ones that fit, then tuning their prompts, skills and connectors to the way your firm does that work.